**If I remember right, the `anthropic_beta_agent` data source shows a rough location used to localize web search results, as a handful of text fields. Is that correct?**

Yes, that is what `user_location` holds. In the Anthropic Terraform provider's `anthropic_beta_agent` data source, which retrieves a Managed Agents agent, the attribute sits at `tools.agent_toolset_20260401.configs.web_search.user_location`. It is described as the "Approximate user location for search result localization."

The object has four fields, and every one is a read-only String: `city`, `country`, `region` and `timezone`. Within the `web_search` block, `user_location` appears next to `allowed_domains`, `blocked_domains`, `enabled` and `permission_policy`.